The general counsel of a small manufacturer has just recorded the facts of a supplier's breach. She is unsure whether to move to a letter, raise it higher up, or dig for more evidence, and she wants options without being steered into one.

In the litigation-legal plugin from Anthropic's claude-for-legal repository, the `demand-intake` skill tells Claude to close with a next-steps decision tree, a short set of branches defined under `## Outputs` in the plugin's CLAUDE.md. There are five default branches: draft the X, escalate, get more facts, watch and wait, and something else.

Those defaults are "a starting point, not a lock-in." Claude is told to customize them to what the skill just produced, which here is an intake for a breach/cure notice. The choice stays with her: "The tree is the output; the lawyer picks."